Claude Mythos 5's lifecycle can be summed up in two dates and one status. Anthropic released the model on June 9, 2026. Its status is listed as Active (verification required), meaning that it is in service for organizations verified through Anthropic's verification programs. Retirement will happen not sooner than June 9, 2027, which is a lower bound and not a fixed shutdown day.